**Precision in the Claude Cookbook RAG guide**

Precision is the proportion of retrieved chunks that are actually relevant, as defined in the Claude Cookbook's retrieval augmented generation (RAG) guide. Its formula is |Retrieved ∩ Correct| / |Retrieved|. A high value indicates an efficient system with few false positives, while a low value suggests that many irrelevant chunks are coming back. The guide's Python code computes it per question, where `retrieved_links` holds the links of the retrieved chunks and `correct_links` is the set of expected links:

```python
true_positives = len(set(retrieved_links) & correct_links)
precision = true_positives / len(retrieved_links) if retrieved_links else 0
```